**We don't offer stock or bonuses. I assume I can drop those paragraphs from the job-post-builder offer letter entirely?**

You can, and the template tells you to. In the offer letter template of the job-post-builder skill in Anthropic's Small Business plugin, both paragraphs are marked "IF APPLICABLE". The field reference says to delete the entire equity section if there is no equity and the entire bonus section if there is no bonus.

When kept, the equity paragraph offers a number of shares or options at fair market value on the date of grant. The grant is subject to approval by the Board of Directors and to the company's equity incentive plan, and it vests over a stated schedule. The bonus paragraph names a target amount or percentage of base salary, subject to company and individual performance.